**Q: I'm new to this and mostly want Claude to help me find my way around our Elasticsearch data: what indices exist, how they're mapped, pulling up one record. Does the Elastic Cloud Serverless plugin have tools for that?**

It does. The Elastic Cloud Serverless plugin for Claude includes five search, document and index tools:

```
platform_core_search
platform_core_get_document_by_id
platform_core_list_indices
platform_core_index_explorer
platform_core_get_index_mapping
```

Going by the names, `platform_core_list_indices` and `platform_core_index_explorer` match your question about which indices exist, `platform_core_get_index_mapping` matches the mappings, and `platform_core_get_document_by_id` matches fetching a single document. The plugin also lists two more tools with the same prefix: `platform_core_list_inference_endpoints` and `platform_core_product_documentation`.